**Import from Claude for Government Web failed**

*Tried to pull my chats into Claude Desktop and the import failed. Who do I contact?*

Nobody yet: try the import again first, from Settings, then **Import and export**, then **Import**. If it keeps failing, ask your administrator. Your administrator is also the right contact when the import finishes but something is missing.

One gap is normal, though. Projects that other people shared with you on Claude for Government Web do not come over to Claude Desktop. It is also worth checking the two prerequisites: Claude Desktop must be up to date, and your work email there must match the one you used on the web app.